**Permission prompts for opening files in Cowork**

Cowork's permission prompt appears at two different rates, depending on file type. For a Microsoft Office or OpenDocument file that can contain macros, such as a `.docm`, `.xls`, or `.odt` file, Cowork asks each time you open it. For other files, it asks at most once per task, the first time you open the file in another app.